# Questions to settle before touching an MCP tunnel's CA (Claude Enterprise)

**Will the tunnel renew its certificate authority (CA) for me?**
No. The tunnel stack leaves the CA alone, and once the CA expires, requests through the MCP tunnel fail.

**How much time do I have?**
The whole replacement has to be complete before the CA's expiry date. If you deployed with your own CA and its key, the deadline moves earlier: finish more than 90 days before expiry.

**My tunnel's page in claude.ai says Beta. Does that matter?**
Yes. A **Beta** badge, a **Beta token**, or a missing **Connect tokens** section each marks a research preview tunnel. Read the guidance on upgrading from research preview before you begin.

**I inherited this deployment. How do I tell which procedure applies?**
Look at what the original deployer supplied:

- `caSecret` in the Helm values, or `--ca-dir` on the Docker Compose `setup` service: a CA and its key. Replace your own CA.
- `serverCertSecret` in the Helm values, or no such flag on the Compose `setup` service: a server certificate. Replace that certificate's CA.
- Neither Helm value, or `--register-ca` on Compose: no certificate. Replace the CA that setup created.

An install made with `kubectl apply` or Kustomize always takes the server-certificate procedure and its Helm steps.

**What must be in hand on the day?**
All three procedures need a terminal that has OpenSSL 3 and can reach each install, plus room for one more CA, since a tunnel holds at most two. For `helm upgrade`, bring the chart version and digest from your records, or recover the digest.

**Can I do it alone?**
An Owner has to take part. Someone with the Owner or Primary Owner role opens the tunnel's page from **Organization settings > Tunnels** in claude.ai.